Sometimes you want to try a second approach to a deck or design in Claude while keeping the first one. For example, you may have asked for a formal one-pager and now want to see a playful one as well. Claude can hold both in separate versions of the chat, each with its own artifacts (the items Claude makes for you to edit and share). The way to get that second version is to edit an earlier message.